**Why the `anthropic-skills` row can drop**

The `anthropic-skills` row of the Claude API endpoint `GET /v1/organizations/analytics/plugins` collects skills that the Claude desktop app adds to some Cowork and Claude Code sessions. Skills used in chat or in cloud sessions almost never add to it. The row can therefore fall while actual skill use does not. One example is work moving to chat or cloud sessions after Chat and Cowork unified (Cowork's features inside claude.ai chat) is turned on.